**Q: We need to pull vendor names and totals from a constant stream of invoice text, and users wait on the result. Is Claude Haiku 5.5 a sensible fit?**

Yes, that matches what it's designed for. Claude Haiku 5.5 is built for high-volume, latency-sensitive work, meaning many requests where response time matters. Extraction, which is your case, is one of the typical examples, along with classification, routing, and subagent tasks. The model supports adaptive thinking, in which it determines when and how much to think, plus the optional effort parameter for trading response quality against speed and cost. It has a 1M token context window and returns up to 128k output tokens.